Bringing your own certificates to a Claude Enterprise MCP tunnel changes two things compared with letting the tunnel stack's setup component create them: no setup token is required, and the upkeep is different. The dates that decide whether requests keep succeeding are the expiry dates of three credentials, because requests fail when any of them lapses. Those three are the certificate authority (CA), the server certificate, and the connect token.